**Is there a way to text Claude from my Mac's Messages app instead of typing into a terminal?**

Yes. The iMessage plugin, listed in the Claude plugin marketplace on claude.com, does this. Its listing calls it an "iMessage channel for Claude Code", and it bridges Claude Code to iMessage on macOS. Once the plugin is installed and configured, you hold the conversation with Claude in Messages.app. The terminal still has a role, because setup and the management of who may reach the assistant are done there with the plugin's commands, `/imessage:configure` and `/imessage:access`.